**`client.beta` in the Claude client SDKs**

`client.beta` is the namespace that the Claude client SDKs provide for calling the Claude API with beta (experimental) features enabled. Its spelling follows the language:

| SDK language | Namespace |
| --- | --- |
| C#, Go | `client.Beta` |
| Java, Rust | `client.beta()` |
| PHP | `$client->beta` |
| The others, such as Python | `client.beta` |

A Python call to create a message through this namespace is written `client.beta.messages.create`.